The Richpanel AI connector for Claude helps a support team decide what to fix and then change Richpanel's AI. It gives a ranked list of what is holding back the team's autonomous resolution rate, along with sample conversations. For making changes, Richpanel says users can alter the AI safely by editing its instructions in a private draft and testing them.